**Q: Our Sentry org enforces SSO. The Sentry autofix quickstart's login went through without complaint, yet the agent gets 403s. Should I just log in again?**

Signing in again won't help if your organization rejects user-bound OAuth tokens, which organizations with enforced SSO or similar identity policies can do on every API call. The Sentry autofix quickstart in anthropics/claude-quickstarts can't read issues from such an organization, and it lists this as a known limitation.

A clean login is expected in that case: consent completes and the credential saves. The failure surfaces later in one of three ways: an `invalid` status from the validation probe that `sentry-login` runs, `mcp_authentication_failed_error` on the session, or 403 from Sentry inside the MCP tool results.